**Separate limits favor separate stores**

Because Claude Managed Agents counts its 10,000-memory limit independently for every memory store (beta), content placed in different stores never competes for the same allowance. A coding agent's setup illustrates this. One developer's formatting preferences go in that developer's store, knowledge common to everyone goes in a shared one, and notes about a particular project go in a third. A catch-all store would draw all of it from a single limit. The practice is known as using focused stores.